**Briefing for mod authors: moving to Claude Code 2.1.333**

Mods are Claude Code extensions that register hooks and call the `$` interface. Version 2.1.333 contained one change marked as breaking for them, one change to hook behavior on resume, and a change to where a built-in mod runs.

**Breaking: the output of `/compact` uses a new door.** Output reaches `session.append` by a named door, such as `command` or `compaction`. What `/compact` prints now arrives by door `compaction`. Any mod that matches `/compact`'s output on door `command` breaks on this version and needs to match `compaction` instead.

**Attachment decisions carry over a resume.** A `prompt.attachment` hook can rewrite an attachment or leave it out. From 2.1.333, a resumed session reuses that earlier rewrite or leave-out and does not ask the hook again. There are two exceptions. One is a new mod hooking it. The other is this call:

```js
$.ui.invalidate('prompt.attachment')
```

A mod author who wants the hook consulted again should make that call and not count on the resume to trigger it.

**The verbs mod runs in more places.** The built-in verbs mod now also runs in `-p`, in the SDK, in Desktop and in IDE extensions. Switching it off now applies to conversations exported from VS Code.

**Attribution is narrower.** An answer to a command names only the plugin that wrote it.